# Design note: SharePoint and OneDrive access for Claude Desktop

This note plans file and list access through the local Microsoft 365 connector, which is configured in its `managedMcpServers` entry.

**Read side.** Claude searches SharePoint and OneDrive with `sharepoint_search` and `sharepoint_folder_search`. It uses `sharepoint_get_lists` and `sharepoint_get_list_items` to discover a site's lists and pages library and to read list items. Finding a site with `sharepoint_find_site` works only on Claude Desktop 19.39161.0 or later. For reviewing how a file is shared, `sharepoint_list_sharing_links` reports what each link allows, who it works for, and when it expires, although it never returns the link's address.

**Write side.** Two scopes divide the work. `Files.ReadWrite.All` covers files and folders that the user can edit: create, update, rename, move, copy, and delete, plus making a sharing link for a file. Combined with `Sites.Read.All`, it also publishes an HTML page on a SharePoint site and changes that page later. List items are governed by `Sites.ReadWrite.All`, which creates, updates, and deletes them.

**Prompts.** Eleven file and list tools are among the 31 write tools that can run without a prompt, for example in Auto mode: `sharepoint_copy_item`, `sharepoint_create_folder`, `sharepoint_create_list_item`, `sharepoint_create_sharing_link`, `sharepoint_delete_item`, `sharepoint_delete_list_item`, `sharepoint_move_item`, `sharepoint_rename_item`, `sharepoint_update_file`, `sharepoint_update_list_item`, and `sharepoint_upload_file`. The rest are 16 Outlook tools, three OneNote page tools, and `teams_create_chat`. Setting a tool to `"ask"` in the entry's `toolPolicy` keeps its prompt.

**Pitfall.** An `"ask"` under a tool's exact name overrides a `"blocked"` for `"*"` or a wildcard. If a wildcard rule is meant to block `sharepoint_delete_item`, that tool must be omitted from the `"ask"` entries.